**Reading the policy messages on plugin connectors**

After a settings change at a travel agency, help-desk technician Amir gets tickets about plugin connectors in Claude Desktop on 3P (third-party). The messages sound alike, but they call for different checks.

For "Your organization’s policy may not allow `<server-name>` to run.", he checks two things. The plugin server lists, `allowedPluginMcpServers` and `deniedPluginMcpServers`, which choose the remote MCP servers from plugins that sessions connect to, must allow the server. The server's entry in the plugin's `.mcp.json` must also be valid. Claude Desktop can skip an entry and still show it as a connector that Claude can't use.

For "Disabled by your organization" or "Your organization’s policy doesn’t allow `<server-name>` to run.", he checks whether `allowedPluginMcpServers` has been set to an empty list.